**The value screen in idea-generation**

The value screen is one of the quantitative screens in the idea-generation skill of anthropics/financial-services. It has six criteria: a price-to-earnings ratio (P/E) below the sector median, EV/EBITDA (enterprise value to earnings before interest, taxes, depreciation and amortization) below its historical average, free cash flow yield above 5%, price/book below 1.5x, insider buying in the last 90 days, and a dividend yield above the market average.